A genealogy research assistant quietly fixes misspelled surnames in old messages before resending a conversation. Its developer is shortlisting newer Claude models and wants to know where that habit gets caught no matter whose account makes the call.

The mechanism is preserved thinking on the Claude API. Each `thinking` block carries a `signature` that records the conversation before it, and the prefix check verifies on replay that this earlier content is unchanged. Four models enforce the check on every account: Claude Fable 5.2, Claude Mythos 5.2, Claude Opus 5.6 and Claude Sonnet 5.6. For Claude Opus 5.6 and Claude Sonnet 5.6, the behavior has not yet been observed directly.

Before adopting any of the four, the developer should make the history append-only, sending a corrected surname as a new message and leaving earlier messages untouched.